Credentials or regulated data can sit inside AI/LLM platforms, vector stores, model packages and training datasets. BigID's plugin on the Claude marketplace counts such findings among the DSPM security cases scoped to AI risk and Shadow AI, and it includes a skill for triaging that group of cases. That skill in the BigID plugin is called `bigid-shadowai-and-ai-risk`.